**Writing `auto_stop` as false in each SDK**

`auto_stop` turns off with a different literal in each SDK that offers the self-hosted work poller for Claude Managed Agents (beta):

- Python: `auto_stop=False`
- TypeScript: `autoStop` set to `false`
- Go: `AutoStop` set to `param.NewOpt(false)`

Once it is off, the poller no longer posts a stop signal after your loop body finishes with a work item. Use these values when the loop calls `handle_item()` (TypeScript: `handleItem()`; Go: `HandleItem()`), because that `EnvironmentWorker` method posts the stop itself.